**Case study: finding new homes for five sandbox jobs**

A support-automation team on Claude Managed Agents (beta) listed five jobs in its `limited` cloud sandbox whose Claude API calls had to leave. The purpose of each call determined where it went.

*Ticket labelling.* The agent reads the label before it drafts a reply, so it needs the result during the session. The team built a narrow custom tool for this one task. Their application runs the tool and checks the input it receives.

*Handoff from the triage agent to the drafting agent.* This call passes work between agents, which makes multiagent orchestration a candidate. It requires agents that can run in the session's organization (the one running the session) and can safely share one sandbox, its files and its vault credentials. Both agents met these conditions, so orchestration replaced the call.

*Handoff to a vendor's agent.* That agent couldn't run in the session's organization, which ruled orchestration out. The team moved the call to its own servers.

*A self-hosted worker process.* It now runs on the team's own infrastructure.

*Credential refresh.* The old script deleted a vault credential and then saved a new one, both from the sandbox. A successful delete or archive makes the old credential unusable for good, whether or not the replacement gets saved, so a vault or vault credential must not be replaced that way from a sandbox. The job became a CI task.

The last case follows the general default: a call that the agent doesn't need mid-session, that carries no work between agents and that doesn't come from a worker is made from your own machine, CI or servers. Calls that save vault credentials fall in this group.